**Post-deploy steps for Claude Gateway on Cloud Run**

Finishing a Terraform deployment of Claude Gateway on Cloud Run means making the Google OAuth client and the gateway configuration agree with the deployed service. The OAuth client needs the gateway's redirect URI registered on it, and `public_url` in `../gateway.yaml` has to match the host. The module in anthropics/claude-code exposes the values for this as Terraform outputs, printed by `terraform output oauth_redirect_uri` for the redirect URI and `terraform output service_url` for the service URL.